**Authorization in Chained Zoom API Calls**

The Zoom plugin is a partner-built Claude plugin in the GitHub repository anthropics/knowledge-work-plugins. It helps with planning, building and debugging Zoom integrations. One of its reference files, `skills/general/references/authorization-patterns.md`, is titled Authorization Patterns and covers two subjects: permission validation middleware and role-based access control for Zoom API integrations. A note at the top sets its boundary. The patterns are meant for the developer's own application and show how authorization logic can be structured in that backend. They do not describe Zoom's internal authorization mechanisms.

The problem the file addresses comes from chaining. When an integration makes several Zoom API calls in sequence, each step may need different scopes (the permission strings granted to an OAuth token, such as `meeting:read`) and different permissions. The patterns therefore validate authorization at every step before that step proceeds.

Validation follows a flow of four steps, always in this order:

1. Check token validity.
2. Validate required scopes.
3. Check resource permissions.
4. Execute the operation.

The first step separates two ways a token can be unusable. If the token has expired, the application can either refresh it or re-authenticate. If the token has been revoked, the flow lists only one response, which is to re-authenticate. The token check comes before any question about scopes, and the Zoom API itself is called only in the fourth step, after the three checks.